**Q: I have a startup idea and access to Claude Code. What does Anthropic's founder guide say I should be doing first?**

Research comes first. Anthropic's guide "The Founder's Playbook: Building an AI-Native Startup" says that startup success in 2026 "requires the discipline of not building until the evidence justifies it." It calls the opening phase the Idea stage and lists four kinds of work for it: research, customer discovery, competitive analysis, and honest evaluation of disconfirming evidence, meaning evidence that counts against your idea. All of that is supposed to happen before you ask Claude Code, Anthropic's agentic coding tool, to generate your first line of production code.